The state of the Claude Console app for Claude Models on Google Cloud (Anthropic managed) tells a Google administrator which way to allow it, though the **Scope** and **Access to Google data** choices stay the same. Start at **Security > Access and data control > API controls** in the Google Admin console. If a person asked for access, the path is **Apps pending review**, then **Configure access**. If the app appears under **Configured apps** after clicking **Manage App Access**, use **Change access**. An app not yet configured calls for **Manage App Access**, then **Configure new app**.